**Q: Phone workflow after Dispatch. What do I use?**

Anthropic names two options in its December 11, 2026 changelog entry retiring Dispatch in Claude Cowork. The first is Cowork in the cloud: Claude Cowork can now run in the cloud, which lets you start and check on tasks from mobile as well as from web or desktop. The second is Projects, which is in beta. The entry's wording is "use Cowork in the cloud or Projects (beta) on eligible plans," so check your plan's eligibility. Sending Dispatch messages is no longer possible.